As a join key for SIEM (security information and event management) data, the Compliance API's `user_id` takes priority over `email_address`. It is an opaque value that identifies the user account, and it reads the same in every Compliance API endpoint and every activity payload. Updating the user's email or display name leaves it untouched. On activities, the field appears as `actor.user_id` when `actor.type` is `user_actor`, and directory email through `actor.email_address` is the fallback when a stable ID is unavailable.